**What shape does a PHP SDK middleware have?**

*I was told to use "a middleware" so our proxy keeps seeing `X-Api-Key` on API version `2026-10-21`. What's the signature, and where do I register it?*

In the Anthropic PHP SDK, a middleware takes a PSR request and a `$next` callable and returns the response. It goes in `requestOptions`:

```php
use Anthropic\Client;
use Psr\Http\Message\RequestInterface;
use Psr\Http\Message\ResponseInterface;

$sendXApiKey = fn (RequestInterface $request, callable $next): ResponseInterface => $next(
    $request->withoutHeader('Authorization')->withHeader('X-Api-Key', $apiKey)
);

$client = new Client(apiKey: $apiKey, requestOptions: ['middleware' => [$sendXApiKey]]);
```

This removes the bearer header that the SDK now sends and restores `X-Api-Key`. Don't use the client's `extraHeaders` as a shortcut. A request with its own `extraHeaders` replaces the client's, and every `$client->beta` endpoint that needs a beta header has them.